Lena leads a small team adding Zoom video to a Unity fitness app. To save time before a demo, an engineer proposes making one long-lasting token by hand and shipping it inside the build. Lena wants to check this against written guidance first.

The Video SDK Unity reference in the Zoom Plugin, a partner-built Claude plugin kept in anthropics/knowledge-work-plugins on GitHub, points the other way. It lists `VIDEO_SDK_TOKEN` under runtime-only values and says that it "should be short-lived and backend-generated." The engineer's plan misses each part, because the token would be fixed in the build, long-lived and made by hand.

Other variables in the reference support the backend approach. `ZOOM_VIDEO_SDK_SECRET`, the token signing secret, is server only, and `VIDEO_SDK_TOKEN_ENDPOINT` holds the URL where the Unity app fetches its token. Lena has the backend generate short-lived tokens that the app fetches at runtime.